**Q: I want to log whenever Claude bundles tool calls, and dispatch each one to the right function. Which fields do I use?**

Count blocks. With the Anthropic Python SDK, filter `response.content` (from `client.messages.create`) for blocks whose `type` is `"tool_use"`. More than one means that Claude called tools in parallel.

```python
tool_uses = [block for block in response.content if block.type == "tool_use"]

if len(tool_uses) > 1:
    for tool in tool_uses:
        print(f"{tool.id} {tool.name}: {tool.input}")
```

Each block exposes three fields for dispatching. `name` says which tool to run, such as `get_weather`. `input` holds the arguments for that call. `id` labels the answer: copy it into the `tool_use_id` of the `tool_result` block that you send back to the Claude API.